**Q: If I ask Claude to edit my Google Doc, does it wreck my formatting? And for a big rewrite, can I review before anything changes?**

Small edits stay contained. With the Claude for Google Workspace add-on (in public beta as of October 6, 2026), Claude can correct a sentence or restyle a heading in Google Docs right where it sits, leaving the formatting around it untouched. For larger rewrites, Claude can offer its edits as suggestion cards in the sidebar. Each card highlights the passage Claude would change, and you choose to apply it or dismiss it. Anthropic's example: ask Claude to tighten the executive summary of a product requirements document and turn the next steps into a table, and it does both in the doc.